# Token Lifetimes in Zoom Authentication

An access token is the credential an application presents when it calls a Zoom API, and it is valid for a limited time. How long depends on the authentication method. The Authentication Guide in the Zoom plugin's rest-api skill references (`skills/rest-api/references/authentication.md`, under `partner-built/zoom-plugin` in Anthropic's knowledge-work-plugins GitHub repository) covers three methods and gives a lifetime for each.

Server-to-Server OAuth, intended for backend automation, issues tokens good for 1 hour. User OAuth 2.0, used to act on behalf of users, has the same 1-hour access token but pairs it with a refresh token lasting 15 years. JWT, which the guide labels deprecated and ties to legacy integrations, has a custom lifetime.

The two OAuth methods handle expiry differently in the guide. A User OAuth app sends its refresh token to `https://zoom.us/oauth/token` with the body `grant_type=refresh_token&refresh_token={refreshToken}`. For Server-to-Server OAuth, the guide's Node.js class `ZoomAuth`, which uses axios, caches the token and records when it will lapse:

```javascript
this.tokenExpiry = Date.now() + (response.data.expires_in * 1000);
```

The multiplication converts `expires_in`, given in seconds, into milliseconds. Before each reuse the class applies a one-minute margin:

```javascript
if (this.token && this.tokenExpiry > Date.now() + 60000) {
  return this.token;
}
```

Only a token with more than 60 seconds left passes this test. In every other case `ZoomAuth` requests a new token.